**`tunnel-client` and `setup` take the forward proxy line differently**

`tunnel-client`, in the reference `docker-compose.yaml` for a Claude Enterprise MCP tunnel, comes with an `environment` key that holds `TUNNEL_ID`, so the forward proxy's address joins it there:

```yaml
  tunnel-client:
    environment:
      TUNNEL_ID: ${TUNNEL_ID:?}
      HTTPS_PROXY: http://proxy.example.corp:3128
```

`setup` has no such key, and you add one. If you deleted `setup` because you use your own server certificate, edit only the client. Make neither edit on a network without a forward proxy.